A Claude Code plugin author who asks to "write a new skill", "create a skill", "add a skill to plugin", "organize skill content" or "improve skill description" is making one of the requests that Anthropic's plugin-dev toolkit lists as triggers for a particular skill. Questions about how to structure a skill, about progressive disclosure, or about best practices for building skills fall to it as well. That skill is named `skill-development`. Its frontmatter gives its version as 0.1.0, and it sits beside six other skills in plugin-dev, within the anthropics/claude-plugins-official repository on GitHub.